**How does my client know that a Managed Agents reply is about to begin, so it can create an empty message bubble?**

Watch for `event_start`. On a Claude Managed Agents (beta) stream connection that has opted in to previews with the `event_deltas[]` query parameter, the stream emits an `event_start` when a previewed event begins. It tells you the type and the `id` of the event that is coming:

```json
{
  "type": "event_start",
  "event": {
    "type": "agent.message",
    "id": "sevt_01abc..."
  }
}
```

Both values sit inside the nested `event` object. Check `event.type` to see what kind of event is starting, and use `event.id` as the key for your bubble.